Flourish Connector, a plugin for Claude, produces interactive, editable charts, according to its Claude marketplace listing. The listing rules out two other kinds of output with the words "No screenshots or throwaway code." The charts come with access, collaboration, branding and publishing features, on one condition: the features available are those that the user's plan includes.